A developer starting a chemistry homework helper finds an older tutorial that assigns Claude a set number of tokens to reason with. She plans to copy that pattern for Claude Opus 5.6.

The tutorial describes extended thinking, which works from a fixed token budget. Extended thinking is deprecated and belongs to earlier Claude models, so it is the wrong starting point for her project.

With the Messages API she can use adaptive thinking, in which Claude decides how much thinking each request needs. In the Python SDK:

```python
client = anthropic.Anthropic()

response = client.messages.create(
    model="claude-opus-5-6",
    max_tokens=16000,
    thinking={"type": "adaptive"},
    messages=[{"role": "user", "content": "Balance Fe + O2 -> Fe2O3."}],
)
```

To adjust the depth, she changes effort, the setting for how readily and how deeply Claude thinks. Thinking counts toward `max_tokens`, so the limit must leave room for the answer too.